A recruiter tests a skill that pulls names out of documents. Her check passes whenever a particular name shows up in the result, yet she doubts that a pass proves much.

The skill-creator plugin in anthropics/claude-plugins-official illustrates this weakness in its schema for `grading.json`, the grader agent's output. The optional `eval_feedback` field there holds improvement suggestions for the evals, and its sample concerns the assertion "The output includes the name 'John Smith'". The reason given is "A hallucinated document that mentions the name would also pass". The sample's `overall` comment states the general problem: "Assertions check presence but not correctness."

The recruiter's check has the same shape. A made-up document containing the name satisfies it just as a correct one does. In her own runs, `eval_feedback` appears only when the grader identifies issues worth raising.